**Q: Cache read cost as a share of input price: what's the number?**

There are three numbers, and the model decides which one you get. Prompt caching bills a cache read as a percentage of that model's base input price:

- **10%** on Claude Sonnet 4.6
- **5%** on Claude Opus 5.6, Claude Opus 5.5, Claude Sonnet 5.6 and Claude Sonnet 5.5
- **2.5%** on Claude Fable 5.2, Claude Fable 5.1, Claude Mythos 5.2 and Claude Mythos 5.1

Worked through per million tokens, Sonnet 4.6 at $3 input reads from cache for $0.30. Sonnet 5.6 at $2 gives $0.10, Opus 5.6 at $4 gives $0.20, and Fable 5.2 at $8 also gives $0.20. Always look up the percentage together with the model name.